An old library-catalog system written in Java pins its JSON library to a release chosen years ago. Before adding Claude-generated book blurbs, the maintainer wants to know whether that pin will conflict with anything. It matters because the Anthropic Java SDK depends on Jackson for JSON serialization and deserialization, meaning the conversion between Java objects and JSON.

The SDK is compatible with Jackson 2.13.4 or higher, and by default it depends on version 2.19.4. A pin below 2.13.4 falls outside the compatible range and needs raising.

Clearing that minimum doesn't settle everything. Older Jackson versions contain bugs that can affect the SDK, and the SDK does not work around all of them. For those bugs, users are expected to upgrade Jackson. The maintainer can remove the pin and accept the 2.19.4 default.